A parser for Claude Enterprise usage records can expect each product's block of metrics to exist even for products nobody in the organization has touched, because lack of usage shows as zero counts instead of a `null` object. A presence check is needed only for Chat and Cowork unified (Cowork's features inside claude.ai chat), whose fields are omitted on deployments that don't offer it. These always-present blocks, such as Cowork or Office Agent metrics on user activity, are the per-product metric objects of the Claude Enterprise Analytics API.